Enterprise Search, a plugin in the Claude marketplace, handles a question in two stages, according to its listing. First, Claude decomposes the user's natural language question into targeted searches across every connected source, meaning each company tool that has been connected, such as chat or email. Claude then synthesizes the results of those searches into a single coherent answer.